**Getting a cited diligence summary from a room of deal documents**

A legal team working on an acquisition may need someone to read the documents in a data room, pick out the issues that are material, and write a summary in which each line points back to its document. Claude can do this work against a connected data room, producing both the flagged issues and a cited draft summary. The product for the job is Claude Cowork, where it is the M&A diligence use case.